**If I define my own tool for Claude, say an order lookup, Claude executes that function for me, right?**

No, the execution stays on your side. With custom tools on Claude Platform, meaning tools that you define yourself, Claude's role is to request a call. Your code is what carries the call out and hands the result back.

For an order lookup, the sequence has three steps. Claude asks to call your lookup tool. Your application then runs the lookup. Finally, your application returns what it found to Claude. Plan on writing the code for those last two steps, since defining a custom tool does not move the running of it over to Claude.